A schema says that `location` is a string, while a sample such as `{"location": "New York, NY"}` shows Claude the city-and-state format. Samples can likewise show when an optional parameter belongs in a call and how nested inputs are structured. The Claude API takes them on user-defined tools and on Anthropic-defined client tools, but not on server tools, the computer use toolset or the browser use toolset. These tool use examples go in the tool definition's `input_examples` field.